A Zoom webhook request passes the signature check in the partner-built Zoom plugin's chatbot example only when its `x-zm-signature` header equals `v0=` followed by a computed hash. That hash is the HMAC-SHA256 hex digest, keyed with the webhook secret token `ZOOM_VERIFICATION_TOKEN`, of this string, where `timestamp` comes from the `x-zm-request-timestamp` header:

```javascript
const message = `v0:${timestamp}:${JSON.stringify(req.body)}`;
```

An absent header raises 'Missing signature headers', and a different value raises 'Invalid webhook signature'. The function doing this is `verifyZoomWebhookSignature`, in `utils/validation.js` of the Claude plugin's example in anthropics/knowledge-work-plugins.